**Passing trusted arguments to skills in `claude -p`**

To hand trusted arguments to a skill or command in a Claude Code `claude -p` or piped run, put them in the prompt rather than in piped input. Version 2.1.348 (December 15, 2026) is the reason: when piped arguments amounted to more than a single plain word, the shell lines that used them were left for Claude to run. The lines concerned are those marked with `!` in skills and commands.